The `claude_code.managed_settings_resolved` OpenTelemetry event (Claude Code v2.1.274 or later) gives administrators a view of how managed settings resolved on each machine. Use it to find machines that run on an unexpected managed source, to find machines where the policy helper is failing, and to learn why a machine refused to start. By default it carries the managed sources and the policy helper's state. The refusal event isn't exported from an interactive session in an untrusted folder.